A lender weighing a debt-heavy acquisition of a building products maker asks what happens to the company in a bad year and whether it could still meet its loan terms. In the datapack-builder skill, part of the investment-banking plugin in Anthropic's financial-services repository, that question belongs to the Downside Case. This scenario is optional, but the skill recommends it for LBO (leveraged buyout) analysis. It is a stress test based on industry cyclicality and the company's vulnerabilities. Claude models a revenue decline reflecting recession risk or competitive pressure, and assumes margin compression under stress from volume deleverage and pricing pressure. It then tests covenant compliance and liquidity, assesses downside protection, and documents the key risks being stress-tested. Like the skill's other scenarios, it arises only if projections are included.